**`/remote-control` in Claude Code**

`/remote-control` makes the current Claude Code session available for Remote Control from claude.ai. The short alias is `/rc`. Remote Control requires a claude.ai subscription. If you run the command while signed out, Claude Code prints a message stating that requirement and tells you how to sign in.